Seed orders for a farming cooperative are planned by an agent that should rethink its list after each soil report. The developer uses Claude Models on Google Cloud (Anthropic managed) and hasn't yet chosen between the Messages API and Managed Agents.

Interleaved thinking, the part of adaptive thinking that happens between tool calls, doesn't force the choice. On this platform both products have it available on the same models:

- Claude Haiku 5.5
- Claude Sonnet 4.6, 5, 5.5 and 5.6
- Claude Opus 4.6, 4.7, 4.8, 5, 5.5 and 5.6
- Claude Mythos 5, 5.1 and 5.2
- Claude Fable 5, 5.1 and 5.2

The products differ for Claude Opus 4.5 and Claude Haiku 4.5. Those two have it in beta on the Messages API, and they interleave only with the deprecated extended thinking.